Some credentials in a Claude Tag Bundle show up in API responses but refuse to be edited or removed by a script. People manage those in claude.ai instead. The Claude Tag API, a beta limited to Claude Enterprise organizations, marks each one by setting `read_only` to `true`. If your code sends an update or a `DELETE` for one anyway, the response is a `400` carrying the code `credential_read_only`.